`mtls` and `bearer_file` are types that you can give `inference.credentials.assertion.auth` on a self-hosted Claude Managed Agents server that uses the `oauth_exchange` supplier. The setting controls how the server authenticates to your assertion callback, the HTTP endpoint that returns the signed statement later exchanged for a short-lived model gateway token. `mtls` presents a client certificate from `cert_file` and `key_file`. `bearer_file` sends a bearer token that the server reads from `token_file`.

```yaml
# Client certificate
auth: { type: mtls, cert_file: /etc/callback/client.pem, key_file: /etc/callback/client.key }
```

```yaml
# Bearer token read from a file
auth: { type: bearer_file, token_file: /etc/callback/token }
```